# Worked example: from a dead install link to an open chat panel

Priya is setting up the Claude Code VS Code extension on a Linux laptop. She clicks an install link, and her editor doesn't open. One fix is to allow the browser to open the editor when it asks. Priya takes the other route: inside the editor she presses `Ctrl+Shift+X` (the Mac shortcut is `Cmd+Shift+X`) and searches for "Claude Code".

The extension isn't listed in the results. For that case there is a manual path. She goes to Open VSX at https://open-vsx.org/extension/Anthropic/claude-code and downloads the `.vsix` file, taking care to choose the one for her platform. From the Command Palette she runs **Extensions: Install from VSIX**.

Next she opens a project folder and finds no Claude icon. VS Code has the folder in Restricted Mode, part of its workspace trust feature, and the Claude Code extension doesn't work in that mode. The folder holds her own project and she trusts it, so she runs **Workspaces: Manage Workspace Trust** from the Command Palette. That command is the fix only when the folder is one you trust.

Priya also learns that she doesn't depend on the icon to start a conversation. The chat panel, where prompts go to Claude, can be opened from the Status Bar or from the Command Palette, which on Linux opens with `Ctrl+Shift+P`.